Account managers at an event-planning platform keep forwarding client emails to engineering with the subject "can we do this with Claude?" The engineering lead wants a short test for sorting them.

Three kinds of request point to offering Enterprise Frontier Safeguards (EFS), which keeps an eligible customer's safety data in a bucket that the platform or the customer holds:

- The client wants models that require 30-day data retention.
- The client wants to choose who holds its safety data.
- The client wants the platform's team or its own team, not Anthropic's, to review what safety monitoring finds.

An email asking for any of these makes EFS worth considering for that client. Before promising it, the platform needs Anthropic's approval to offer EFS, and account managers should know that the offering is in beta.